**Q: I only want my server list to survive container restarts, so I'm adding a volume for the MCP Inspector. That doesn't affect my credentials, right?**

It does. In MCP Inspector v2 running under Docker, mounting a volume on `/home/node/.mcp-inspector` also changes where secrets go. They stop living in memory and get written to `secrets.json` on that volume, in plaintext unless you supply a key.

From then on, three groups can read the file: root, every member of the host's `docker` group (membership is equivalent to root), and anyone who gets a backup, snapshot or copy of the volume. To encrypt it, provide a key through `MCP_INSPECTOR_SECRET_KEY_FILE`, although encryption still doesn't stop root or the `docker` group.